**Explaining commands and skills to a new teammate**

Malik is writing an onboarding note for a web agency. His old draft has two long chapters: one about the team's custom shortcuts typed after a `/` in Claude Code, and one about its skills. New hires keep asking why these are two separate ideas, and Malik worries that an update may have changed how either one works.

The relevant change came in Claude Code 2.1.3, released January 9, 2026, which merged slash commands and skills. The stated purpose was to simplify the mental model, and the merge brought no change in behavior.

For Malik this means he can fold the two chapters into one explanation for anyone on 2.1.3 or later. He can also tell the team that the merge itself did not alter how their existing slash commands and skills behaved.